**Questions and answers on the mabl plugin for Claude**

*What benefit does the mabl plugin's listing claim?*
The listing in the Claude marketplace on claude.com, which presents the plugin as the MCP server for mabl, claims that teams using it can keep the speed of agentic development without surrendering the quality, compliance, and control required by business-critical applications. The claim belongs to the listing.

*Which tools on the mabl MCP server concern analysis and comparison?*
They include three analysis tools, `analyze_mabl_failure`, `analyze_mabl_results`, and `analyze_test_impact`, along with `check_release_readiness`. Version comparison is represented by `compare_mabl_flow_versions` and `compare_mabl_test_versions`.

*What objects do its creation tools name?*
The creation tools include eight names, covering an application, a branch, credentials, a data table, an environment, a flow, a plan, and a test:

```
create_mabl_application
create_mabl_branch
create_mabl_credentials
create_mabl_data_table
create_mabl_environment
create_mabl_flow
create_mabl_plan
create_mabl_test
```

*Do any tool names mention Xray or Playwright?*
Yes. Two names contain "xray", `assign_xray_to_mabl_plan` and `assign_xray_to_mabl_test`, and one contains "playwright", `export_mabl_test_playwright`.

*Does every tool name include the word "mabl"?*
No. The server lists `get_current_user`, which lacks it, and the same is true of `analyze_test_impact` and `check_release_readiness`.